An office administrator at a growing architecture firm has a Monday list: look up details on a few staff, correct one person's record, sort people into the right groups, and bring two new hires into the company's Windmill workspace.

These tasks fall under "People data" in the Windmill HR connector for Claude, which connects Claude to the Windmill performance review platform. The marketplace listing says the connector can query and update employees, manage groups, and invite workspace members. She can work through the list as requests to Claude, one at a time, instead of clicking through dashboards. What she can see and change follows her own account, since the listing states that all access respects her Windmill role and permissions.